A task that the agent closed too early isn't lost, because you can reopen it. Claude Duet (research preview) is able to close tasks on your behalf once it can see that they're over. To view the work it has under way, and to spot the items waiting on your input, which are highlighted, open the Tasks tab at the bottom of the phone app's screen.